A used-car marketplace extracts specifications from seller descriptions with Claude Opus 4.7. Sellers omit details often, so the developer let 19 fields hold either text or an empty marker, each written this way:

```json
{ "type": ["string", "null"] }
```

That design is over a limit. The extraction uses structured outputs on Claude Platform, which constrain output to a JSON schema. A parameter that uses a type array like this one, or `anyOf`, has a union type. On Claude Mythos Preview and models with a version number of 5.5 or lower, a request can have at most 16 such parameters, added up across all of its strict schemas.

Union types are especially expensive because they create exponential compilation cost when the schema is turned into a grammar. The developer needs to convert at least three fields to a single type. Any he makes optional should be listed after the required properties.